**Checking whether a request wrote to or read from the cache**

To see what prompt caching did on a Claude API call, compare four numbers: tokens stored in the cache, tokens retrieved from it, ordinary input and output. They are `cache_creation_input_tokens`, `cache_read_input_tokens`, `input_tokens` and `output_tokens` respectively. The Python code in the Claude Cookbook tutorial published August 14, 2024 accessed the last two directly and read the cache pair with `getattr`, supplying a default such as `"---"`:

```python
getattr(response.usage, "cache_creation_input_tokens", "---")
```

All four values come from the response's `usage` object.